A developer wiring Claude into a restaurant reservation assistant has a configuration field for a workspace identifier. He pasted in his AWS account number because it was the only ID at hand.

Claude Platform on AWS uses a different value. A workspace ID begins with `wrkspc_` and continues with an alphanumeric identifier, so anything lacking that prefix is the wrong string. It is the value the `anthropic-workspace-id` header carries on inference and resource requests.

The ID exists only once a workspace does. The AWS Console prompts for creating one as soon as Anthropic organization setup is complete. After that he can look it up in either of two places: under **Workspaces** on the **Claude Platform on AWS** service page in the AWS Console, or in the Claude Console.